**Q: Leadership wants one team to try Claude Enterprise before the rest of the company touches it. How should I set up access?**

What you're describing is the "pilot, then widen" approach, and it is the right pick when your rollout objective calls for testing Claude with one team before giving members access. Grant the surfaces, meaning the places members use Claude such as Claude chat or Claude Cowork, to the pilot group alone. Whatever that team's experience teaches you then shapes the wider rollout. The remaining groups wait until your objective says it is time to widen. One caution on mechanics: members on built-in roles get every surface that is on organization-wide, whereas Custom-role members get a surface only when you grant it to their role.